**What should I have ready before Managed Agents onboarding begins?**

*First time here. Do I need a tool list and a system prompt written before I start, or is a rough idea fine?*

A description of the task is enough. The first step of Claude Managed Agents onboarding asks two things: what the agent should do, and what kicks it off, whether that is a person, an event or a schedule. For example: "Every Monday, summarize our open issues into a spreadsheet."

The agent config (tools, skills, model and system prompt) is then drafted from your description and shown as a proposal for you to react to. After that come the environment, which is the sandbox the agent runs in, and a live test session.